A Claude support chatbot for a car insurer should keep its replies on car insurance or on the particular thing the customer asked, and the aim is for 95 percent of responses to do so. That share is the bot's topic adherence. The chatbot should also point customers to useful links or sources. The benchmark here counts only the interactions in which extra information could help, and it asks for relevant sources in 80 percent of them. Frequency and relevance of those offered sources are recorded as citation provision relevance.